**PHP and Go spelling of the path that gets refusal fallback**

*The examples I've seen say `client.beta.messages`. That isn't valid PHP, and our other service is in Go. What do I call so the Anthropic SDK's refusal-fallback middleware applies?*

That middleware resends a declined request (`stop_reason: "refusal"`) to a fallback model, and it acts on requests sent through one call path whose spelling varies by language:

| SDK | Call path |
| --- | --- |
| PHP | `$client->beta->messages` |
| Go, C# | `client.Beta.Messages` |
| Java | `client.beta().messages()` |
| The other SDKs | `client.beta.messages` |

Using the right path is not enough by itself, because the middleware runs only once you register it. A streaming request can also return the refusal without a resend.